Under Resumable Messages (beta, Claude API), `output_tokens` never counts the same output a second time. A turn may be paused and resumed across several requests, yet each piece of output adds to that count only once. Refusals involve one more rule: when text is refused and another model starts that text again, the bill includes the output of the first model as well as the output of the second.